**What Claude Tag loads from a cloned repository**

Claude Tag, which runs Claude Code sessions from Slack, loads a specific set of files once it finishes cloning a repository into the session's sandbox:

- `CLAUDE.md`
- `.claude/CLAUDE.md`
- `.claude/rules/*.md`
- the skills in `.claude/skills/`

Hooks are an exception. Any hooks defined in the repository's `.claude/settings.json` don't run in the session, even though the file sits in the same `.claude` directory.